**I've got my Zoom Linux bot joining meetings. I assumed recording and chat would need separate services, the way auth has its own. Is that how it works?**

No, those features hang off the meeting service you already have. In the Zoom Meeting SDK for Linux, as described by the Linux reference in the partner-built Zoom plugin (anthropics/knowledge-work-plugins), `IMeetingService` hands out one controller per feature:

- `GetMeetingVideoController()` returns `IMeetingVideoController*` for video control.
- `GetMeetingAudioController()` returns `IMeetingAudioController*` for audio control.
- `GetMeetingRecordingController()` returns `IMeetingRecordingController*` for recording control.
- `GetMeetingParticipantsController()` returns `IMeetingParticipantsController*` for participants.
- `GetMeetingChatController()` returns `IMeetingChatController*` for chat control.

The reference fetches the recording controller like this, where `m_pMeetingService` is the meeting service pointer:

```cpp
IMeetingRecordingController* recordCtrl = 
    m_pMeetingService->GetMeetingRecordingController();
```

Check the names against your SDK headers, since they can vary by version.